A pending change to a live Linked billing app (Claude Platform OAuth, beta) affects customers differently until Anthropic approves it. Those who already linked stay linked, and the requests you bill to them keep working. A customer who unlinks in this period can link again only through a person on the app's **Test users** list. Any change to a customer's spend cap follows the caps-while-testing rules, the ones that govern caps for an app in testing.